**I administer Claude Code for our engineering team. Can I keep everyone at 1M before compaction instead of the 400K default, and will it be locked?**

You can set it for everyone, but it won't be locked. In managed settings, add a `modelSettings` entry for each 1M model version your developers use:

```json
{
  "modelSettings": {
    "claude-opus-5-5": { "autoCompactWindow": 1000000 }
  }
}
```

`autoCompactWindow` is how full the context can get before Claude Code compacts the conversation. The managed entry replaces any size a developer saved for that model. A developer can still override it with the `--autocompact` flag or the `CLAUDE_CODE_AUTO_COMPACT_WINDOW` environment variable. If a computer runs the Desktop app and has no managed settings yet, also set `parentSettingsBehavior` to `"merge"`. For Desktop users on Windows who work in WSL, allow WSL sessions too.